**Our CI jobs run Claude Code non-interactively, and the first turn sometimes sits there while MCP servers connect. Can I cap that wait?**

Yes. Claude Code 2.1.274 added the environment variable `CLAUDE_CODE_MCP_STARTUP_WAIT_MS` for this case. It bounds how long the first turn of a non-interactive session waits for MCP servers (external tool servers that use the Model Context Protocol) that are still connecting. Setting it to `0` tells Claude Code not to wait at all:

```bash
export CLAUDE_CODE_MCP_STARTUP_WAIT_MS=0
```

Any other value you choose acts as the upper limit on the wait. The variable governs the first non-interactive turn.